**URL and headers for creating a vault credential with curl on the Claude API?**

Send a POST to `https://api.anthropic.com/v1/vaults/$VAULT_ID/credentials`, where `$VAULT_ID` identifies the vault that will hold the credential. This example uses four headers: the JSON content type, the API version `2026-10-21`, the Managed Agents beta flag `managed-agents-2026-04-01`, and your API key as a bearer token in `Authorization`.

```bash
curl https://api.anthropic.com/v1/vaults/$VAULT_ID/credentials \
    -H 'Content-Type: application/json' \
    -H 'anthropic-version: 2026-10-21' \
    -H 'anthropic-beta: managed-agents-2026-04-01' \
    -H "Authorization: Bearer $ANTHROPIC_API_KEY" \
    -d '{
          "auth": {
            "token": "bearer_exampletoken",
            "mcp_server_url": "https://example-server.modelcontextprotocol.io/sse",
            "type": "static_bearer"
          }
        }'
```

This URL and `Authorization` header are for the direct Claude API. Claude Platform on AWS and Google Cloud (Anthropic managed) use different hosts and authentication.